**Are "Tunnel OAuth configuration" and "split metadata" step one and step two of the same MCP tunnel setup in Claude Enterprise? I was planning to do both.**

They are alternatives, so complete only one. Both make OAuth sign-in work for a tunneled MCP server when the authorization server is private or blocks Anthropic, and they differ in where Claude gets the endpoint URLs.

With Tunnel OAuth configuration, a connector setting holds the URLs, and the OAuth metadata documents stay as they are. With split metadata, you change the documents to list one hostname for browsers and a tunnel hostname (reachable only by Claude) for Claude's calls.

The real step one is shared: add a tunnel route to the authorization server. That route needs no connector of its own.